**My Claude Code session is isolated in a worktree, but it spawns subagents and sometimes runs in the background. Do those escape the rules that keep it out of my main checkout?**

They don't. The checks that block an isolated session's file edits, command working directories and git redirects into the main checkout also cover every subagent Claude spawns from that session. Subagents that run in a worktree of their own carry the same checks. It makes no difference whether the session is interactive or was started in the background. As for what gets protected, the checks apply to the repository you launched Claude Code from, and they also cover the main checkout that a linked worktree is linked from. These checks have gaps for commands, such as a `cp` into the main checkout, where your permissions and sandboxing settings still apply.